### Picked the wrong organization at first sign-in

*"I belong to two Claude Console organizations and clicked the wrong one when creating my `ant` profile `work`. Later sign-ins keep reusing it. Must I throw the profile away?"*

You can keep it. An `ant` CLI profile holds on to its organization and workspace for later sign-ins, but both are editable: write `organization_id` or `workspace_id` with `ant profile set`, then sign in again.

```bash
ant profile set workspace_id wrkspc_01... --profile work
ant auth login --profile work
```

For the organization, use the same form with `organization_id` as the key. Don't skip the sign-in: after a `workspace_id` edit, credentials issued beforehand aren't rebound until `ant auth login` runs again under that profile. Signing in under a brand-new profile is the other route.